Visitors become signups, signups reach activation, free users start paying, trials turn into paid subscriptions, and monthly customers switch to annual plans. The metrics-review skill in Anthropic's product-management plugin lists these five transitions as common funnels. In each, the share of users who advance from one stage to the following stage is what the skill calls conversion.